High winds close a chairlift at noon, and a ski resort's guest-services app tries to tell its running agent to stop recommending that lift. The API answers with `model_does_not_support_mid_conversation_system`.

The developer chose the right event. In Claude Managed Agents (beta), `system.message` appends privileged system-level context to a session, and that context applies to the accompanying turn and to every later turn, which suits an instruction that must hold for the rest of the conversation.

The rejection concerns the model. Only some models accept `system.message`, and the API refuses the event with that error when the session's primary model is not one of them. A resort that depends on mid-session notices like this needs a primary model that supports the event.